**Which kinds of content must the parser handle?**

Mei inherited a chat client whose message parser crashes when a connected server sends the model anything other than plain words. She wants a complete list of cases for her switch statement.

The messages belong to Sampling in the Model Context Protocol (MCP), where servers request model generations through the client. A content block's `type` takes one of five values: `text`, `image`, `audio`, `tool_use` (the model asking to call a tool) and `tool_result` (the tool's answer). The blocks are subject to content constraints. For example, a user message containing `tool_result` blocks must contain only tool results, with no text, image or audio beside them.

Mei should also know that Sampling is deprecated as of protocol version `2026-07-28`: new implementations should not adopt it, and existing ones should migrate to LLM provider APIs directly.